A cloud engineer counts hundreds of calls from Claude Code sessions to her company's AWS account but finds only a handful of token events in the activity history, and she suspects gaps.

The Compliance API feed (`GET /v1/compliance/activities`) does not log these events per request. `ccr_agent_proxy_anthropic_oidc_token_minted` is recorded once per fresh short-lived identity token the Claude Code agent proxy mints for an anthropic_oidc credential. `ccr_agent_proxy_anthropic_oidc_token_exchanged` is recorded once per call that exchanges such a token for short-lived credentials in the organization's own cloud. It covers exchange targets only, such as "aws" and "gcp"; the "direct" target has no exchange step. A request served from the token cache mints nothing, and one served from the exchanged-credential cache does not exchange again, so neither is recorded. Per-request detail is in the agent proxy network events.